Anthropic's pre-built finance agent reference architectures are a set of ten templates that the company has shipped for financial services work. Each one gathers the skills, tools, and data connections that a particular workflow needs into a single package. Skills here are reusable, encoded workflows that teach Claude how to complete a specific task in a repeatable way. A firm does not have to use a template unchanged: it can customize it to its own modeling standards, data sources, and review steps.